**Our team uses the same folder for nearly every task in Claude Desktop on 3P, and people are tired of picking it and confirming they trust it. Can an admin preselect it?**

Yes. In the managed configuration for Claude Desktop on third-party (3P), write that folder's `allowedWorkspaceFolders` entry as an object and set `isDefaultSelected` to `true`:

```json
[{"path": "~/Documents/Claude", "isDefaultSelected": true}]
```

The folder then appears already selected on the new-task page, and the trust prompt is skipped for it. Preselection doesn't force the folder on anyone, because users can still remove it. `allowedWorkspaceFolders` is also the allowlist of attachable folders, so with this value users may attach only folders inside `~/Documents/Claude`.